`sdktrace.WithSyncer(exporter)` is the argument that ties an exporter (the component that outputs spans) to a new OpenTelemetry tracer provider (the object that creates them) in a console-tracing setup for the Anthropic Go SDK. A deferred shutdown comes right after the provider is built:

```go
provider := sdktrace.NewTracerProvider(sdktrace.WithSyncer(exporter))
defer provider.Shutdown(ctx)
```

The `sdktrace` prefix is an import alias, declared as `sdktrace "go.opentelemetry.io/otel/sdk/trace"`.